**Change-impact memo: two feature flags that alter our stop-reason handling (Claude Messages API, Python SDK)**

Our research agent is about to adopt strict tool use and to try the Resumable Messages beta. Both changes touch the code that reads `stop_reason`, the response field that explains why Claude stopped generating.

**Current behavior.** A `match response.stop_reason:` block has cases for `"tool_use"`, `"max_tokens"`, `"model_context_window_exceeded"`, `"pause_turn"` and `"refusal"`. The wildcard `case _:` takes `end_turn` and regards any other value as a complete response. For `pause_turn`, which the API returns when the server-side sampling loop for server tools such as web search hits its iteration limit (default 10), the handler adds the paused response to `messages` without edits, passes back the container ID if there is one, and resends.

**Flag 1: strict tool use.** With strict tools or structured outputs, a response might in rare cases not match our schema. Models later than Claude 5.5 can signal this with `schema_enforcement_failed`. Today that value would land in the wildcard. The new branch throws the response away, and none of its tool calls may be executed:

```python
match response.stop_reason:
    case "schema_enforcement_failed":
        return None  # discard; run no tool calls
    case "tool_use":
        return handle_tool_use(response)
    # the remaining cases follow
```

**Flag 2: Resumable Messages (beta).** Once a request enables this feature, a `pause_turn` response is continued with its resumption token. Our existing resend logic supplies no token, and a continuation request that enables Resumable Messages without one can return a 400 error. The pause handler therefore needs a separate path for flagged requests. The Resumable Messages procedures also replace the standard steps for `max_tokens`, `tool_use`, `refusal` and `model_context_window_exceeded` on those requests, so those handlers need review before the flag goes on.